**Lecture notes: baseline and override in the agent toolset**

The built-in toolset of Claude Managed Agents (beta), added with the type `agent_toolset_20260401`, is configured in two layers. The `default_config` object is the lower layer and applies to every tool. The `configs` array is the upper layer: each entry concerns a single tool and takes precedence over the baseline for it.

An entry is matched to its tool by `name`, for example `web_search` or `bash`. The optional `type` field carries the same value as `name`. The `enabled` field switches the tool on or off. The `permission_policy` field answers a different question, namely what happens to a call: it runs without confirmation, it requires confirmation, or it goes to the server, which evaluates each call.

Two patterns follow from the layering. One leaves the baseline alone, so that all tools stay on, and marks unwanted tools with `enabled: false`. The other sets `default_config.enabled` to `false` and lists the needed tools with `enabled: true`.

The second pattern looks like this in the `tools` argument of an `anthropic_beta_agent` resource in the Terraform provider, where only `bash`, `read` and `write` end up enabled:

```hcl
tools = [
  {
    agent_toolset_20260401 = {
      default_config = { enabled = false }
      configs = [
        { bash = { enabled = true } },
        { read = { enabled = true } },
        { write = { enabled = true } },
      ]
    }
  },
]
```

Spelling depends on the SDK. In C# and Go the fields are `Configs`, `Name`, `Type` and `PermissionPolicy`. Java and PHP call the policy field `permissionPolicy`.